**Which exceptions should I catch around a Claude stream in Python?**

*Streaming works on the happy path. What does error handling look like?*

In the Claude API Python SDK, put the entire `with client.messages.stream(...)` block inside `try`, then catch three exceptions in this order:

```python
try:
    with client.messages.stream(
        model="claude-opus-5-6",
        max_tokens=64000,
        messages=[{"role": "user", "content": "Write a story"}]
    ) as stream:
        for text in stream.text_stream:
            print(text, end="", flush=True)
except anthropic.APIConnectionError:
    print("\nConnection lost. Please retry.")
except anthropic.RateLimitError:
    print("\nRate limited. Please wait and retry.")
except anthropic.APIStatusError as e:
    print(f"\nAPI error: {e.status_code}")
```

`anthropic.APIConnectionError` means the connection was lost, and the response is to retry. `anthropic.RateLimitError` means you were rate limited, so wait before retrying. `anthropic.APIStatusError` comes last and handles other API errors, with the status code available as `e.status_code`.